Claude Opus 5.6 is the current Opus model and the recommended replacement for the deprecated Claude Opus 4.5. It raises the context window from 200K tokens to 1M tokens and doubles the max output on the synchronous Messages API from 64K tokens to 128K. Base prices fall as well: input goes from $5 to $4 per million tokens (MTok), and output goes from $25 to $20 per MTok.